Two colleagues at a travel agency, one in Lisbon on a phone and one in Montreal on a laptop, type the same question about ski holidays and see different results. Their manager wants a fair plan for comparing such results over several rounds instead of swapping one-off screenshots.

The skill built for that planning is `ai-search-localized-observation`, part of Automations.app's AI Search & SERP plugin on the Claude marketplace. It plans controlled, repeated observations of either search results or AI answers. The plan spans four kinds of settings: geography, language, device and personalization. The colleagues' comparison mixed at least place and device, which are two of the settings that the skill covers. Its description carries one condition: the observations are planned while respecting access limitations.